**Recognizing a retrieved environment in Claude API JSON**

A JSON object with `"type": "environment"`, `"scope": "organization"` and an `id` starting with `env_`, such as `env_011CZkZ9X2dpNyB7HsEFoRfW`, matches the sample of a retrieved Claude API environment. Next to those three fields sit `name`, `description` and `metadata`, the timestamps `created_at` and `updated_at`, an `archived_at` field that is null in the sample, and a nested `config` object. This is the example 200 response of the beta Get Environment endpoint, `GET /v1/environments/{environment_id}`.